**Q: Our lab produces new experimental results all the time. Does ToolUniverse assume a single question and a single answer, or can the work evolve as our data comes in?**

The work can evolve. For human-AI collaboration, ToolUniverse supports a continuous loop with four parts: generating hypotheses, making tool calls that seek information, executing research objectives, and refining internal models. The refinement happens as new experimental data arrive and as insights are generated, so fresh results from your lab can feed into the next round of hypotheses. To work this way with Claude, use the ToolUniverse integration, which is a desktop extension in the Claude Desktop App and gives Claude more than 600 vetted scientific tools.